A merchandiser newly hired at a television shopping channel in Seoul wants to know whether any rival has handed supplier questions about product checks to an automated helper. One documented example is Lotte Homeshopping, a large ecommerce company that Anthropic's case study describes as one of Korea's top home shopping operators, specializing in quickly sourcing trendy merchandise and delivering it to customers. Lotte Homeshopping uses Claude, Anthropic's AI model, to power an assistant called Moni. Moni streamlines quality assurance (QA), the review that products go through before launch, and gives product partners support 24/7. The case study credits the assistant with shorter response times and better satisfaction across the company's retail network.